**Q: Our landing page has customer quotes on it. If one of the people quoted has some tie to our company, what does the claude-for-legal marketing-claims-review skill do about that?**

It treats testimonials and reviews as a "disclosure overlay," its term for copy that falls under an additional disclosure regime. According to the skill, material connections between the speaker and the advertiser are typically disclosable. In your case, the speaker is the person quoted and the advertiser is your company. The word "typically" matters, since the skill does not say that every connection must be disclosed. It tells Claude to research the current rules on the form the disclosure takes and where it is placed, and to verify that those rules are current in the applicable jurisdictions.